**How to prepare a new cookbook for anthropics/claude-cookbooks**

These steps follow what the pull request template of the GitHub repository anthropics/claude-cookbooks asks of a contributor who submits a new cookbook. The template's Cookbook Checklist, covered in steps 1 and 2, also applies to significant updates to an existing cookbook.

1. Review the cookbook's content against the first four items of the Cookbook Checklist. It needs a clear, descriptive title and a problem statement or use case description. Its code should be well commented and easy to follow, and it should include expected outputs or results.

2. Add an entry for the cookbook to `registry.yaml`, which is the fifth checklist item. You can write the entry manually, or run this command with the path of your notebook in place of the placeholder:

```
/add-registry <notebook-path>
```

3. Run the cookbook on your own machine. The Testing section asks you to describe how you tested your changes, and it has two boxes to check:

```markdown
- [ ] I have tested this cookbook/change locally
- [ ] All cells execute without errors
```

4. Write the Description section. Give a clear and detailed description of your changes, and because this is a cookbook contribution, say what the cookbook demonstrates and why it is valuable.